**Q: Shouldn't I add `cache_control` to every Claude API request just in case? Worst case it does nothing.**

The worst case costs money. Prompt caching works by matching a prefix, meaning the opening bytes of the rendered prompt up to a `cache_control` marker. If your prompts differ from the very start, for example the first 1K tokens change on each request, no later request can reuse what was stored.

Each marked request then pays the premium charged for writing to the cache, and none of those entries is ever read. For prompts that are different from the beginning every time, don't cache at all and leave `cache_control` off.